# Five apps, five answers: matching a need to a Claude feature

Thinking titles are a beta option of the Claude Messages API. With `thinking.display` set to `"titles"` and the `thinking-display-titles-2026-12-01` beta sent, short status lines stream while Claude thinks. The cases below show where they fit and where another feature does.

**A spreadsheet assistant streams its answers, and users stare at a blank panel during long reasoning. They only need to know that work is under way.** This is the intended use of thinking titles: a streamed response, a wait with no text, and a wish for a status line instead of the reasoning.

**A chess coach wants players to read how Claude reasoned about a position.** A thinking summary shows the reasoning. The coach can't request titles alongside it, because titles occupy the summary's place in each thinking block, and one request receives one or the other.

**A research tool calls several tools per question and wants to surface just the notes between those calls.** Progress updates serve that need.

**A dashboard tracks an agent built on Managed Agents.** Titles are unavailable there. An agent has no `thinking` field, which leaves no display setting to configure. Session events are the way to follow the agent's progress.

**A nightly script sends non-streaming Messages API requests and sets `"display": "titles"`.** It gets no titles. Streaming is required, and for a request that can't receive titles the API treats `"titles"` as `"omitted"`. The script would have to stream to see any.